**Enforcing allowed Claude Code versions across an organization**

An administrator may have two separate goals for Claude Code versions. To stop updates from installing anything below a given version, in a way that no user or project setting can undo, put the `minimumVersion` key in managed settings. That key constrains updates and nothing more. To go further and keep Claude Code from starting at all on a version that is too old or too new, add the managed settings `requiredMinimumVersion` and `requiredMaximumVersion`.